**The 1568 visual-token cap and a 1075x1520 scan**

The 1568 visual-token cap applies to standard-tier models in the Claude API, which are all models other than Claude 4.7 and later. It can force a resize even when width and height are each below the 1568 px edge limit. Visual tokens are computed as `ceil(width / 28) * ceil(height / 28)`, so a 1075x1520 scan costs 2145 and is over the cap. Claude resizes it to 924x1307, which costs 1551, and any coordinates it returns describe that smaller image.